The founder of a small consulting firm has customer information spread across company records, deal entries, and notes written by different people over time. He wants to prepare a plan for next quarter and a round of follow-ups, but the pieces never sit in one place.

The Claude marketplace listing for item speaks to that problem in its own words: "Turn scattered CRM data into usable context for research, planning, follow-ups, and customer-facing work." CRM means customer relationship management data, the records a business keeps about its customers. The listing names four uses: research, planning, follow-ups, and customer-facing work. His quarterly plan falls under planning and his outreach under follow-ups, and he would bring his data into Claude by adding item from its marketplace page.